**Opening and preparing the RTMS media socket**

Two calls follow a successful media connection in the Zoom plugin's Real-Time Media Streams (RTMS) bot example, kept in anthropics/knowledge-work-plugins: `subscribeToStreams(ws)` first and `setupKeepAlive(ws)` second, both applied to the media WebSocket returned by `connectMediaSocket(mediaUrl)`. If the connection fails, the bot retries just as it does for signaling. It pauses `connection_retry_delay_ms` between tries and throws an error once `connection_max_attempts` tries have failed. The function that combines the retries with this setup is `connectMediaWithRetry(mediaUrl, signalingWs)`.